**`RewindFilesResult` in the TypeScript Agent SDK**

`RewindFilesResult` is the type that describes the result of a `rewindFiles()` operation in the TypeScript Agent SDK (`@anthropic-ai/claude-agent-sdk`). Only `canRewind`, a boolean, is required. The other five fields are optional: `error` is a string, `filesChanged` is an array of strings, and `insertions`, `deletions` and `skippedLinks` are numbers. `skippedLinks` requires Claude Code v2.1.216 or later.

```typescript
type RewindFilesResult = {
  canRewind: boolean;
  error?: string;
  filesChanged?: string[];
  insertions?: number;
  deletions?: number;
  skippedLinks?: number;
};
```